While scripting a research assistant for a biotech lab, a developer learns that agents on Claude Platform are in beta. He starts hunting for the opt-in header to add to every terminal command, then notices that his commands already work without one and wonders why.

The `ant` CLI adds it for him. Commands under the `beta:` prefix automatically send the appropriate `anthropic-beta` header for that resource. The `--debug` flag, which prints the exact HTTP request and response to stderr, confirms this:

```bash
ant --debug beta:agents list
```

```text
GET /v1/agents HTTP/1.1
Host: api.anthropic.com
Anthropic-Beta: managed-agents-2026-04-01
```

The command passed no beta value, yet the request carries `Anthropic-Beta: managed-agents-2026-04-01`. He needs `--beta <header>` only to override that default, for example to opt into a different schema version.